**Why does listing project tag values return 404 from curl but work in the SDK?**

*This is driving me a bit crazy. Through the SDK I can list the values of our project tag key fine, but my hand-written curl to the same URL gets a 404. Same key, same ID. Ideas?*

Most likely your curl lacks the beta header. Every call to List Project Tag Values (`GET /v1/organizations/apps/project_tag_keys/{project_tag_key_id}/values`) must include it:

```bash
-H 'anthropic-beta: ce-project-tags-2026-10-09'
```

The SDKs and the `ant` CLI attach this header on your behalf, which explains why they succeed while a raw request without it gets `404`. The same status is also returned when the organization has no access to project tags, since that Admin API is in beta for eligible Claude Enterprise organizations.